Append-only is the rule for a Claude API message thread (beta): messages are added at the end, and stored ones can't be edited. Each response `id` can be continued a single time, so the `previous_message_id` of a continue request should be the newest response `id` in the thread. After every turn, replace the `id` you saved with the one just returned. Editing an earlier message, or branching from it, requires a new thread started with a create request.